`eval-viewer/generate_review.py` is the script that Anthropic's skill-creator skill (claude-plugins-official repository) uses to show test results to the user. Claude launches it in the background and stores the process ID:

```bash
nohup python <skill-creator-path>/eval-viewer/generate_review.py \
  <workspace>/iteration-N \
  --skill-name "my-skill" \
  --benchmark <workspace>/iteration-N/benchmark.json \
  > /dev/null 2>&1 &
VIEWER_PID=$!
```

For iteration 2 and later, `--previous-workspace <workspace>/iteration-<N-1>` is passed as well. The skill asks Claude to create the viewer with this script and says there is no need to write custom HTML.